**Traces endpoint URL** is an optional setting of a Claude API OpenTelemetry destination, found in the Claude Console under **Advanced** in the **Traces** section. It takes the full URL of your observability platform's traces endpoint, for example `https://gateway.example.com/custom/traces`. When it is set, the API sends to that URL instead of the OTLP endpoint URL plus `/v1/traces`. Its host must be the same as the host of the OTLP endpoint URL.